**Q: I keep seeing "DSMB" in the draft from Anthropic's clinical-trial-protocol skill. Who sits on it, how often do they meet, and what do they actually do?**

A DSMB is a data and safety monitoring board. The skill's Section 10.6 guidance (anthropics/healthcare repository) describes it as 3-7 independent experts, spanning clinical, biostatistician and ethicist roles, who operate under a formal charter. It meets quarterly, semi-annually or annually. Closed sessions deal with unblinded data, and open sessions deal with blinded data.

The board reviews unblinded safety and efficacy data, assesses benefit-risk and evaluates the stopping rules. It then recommends whether to continue, modify or terminate the study.